Lena, a data engineer, needs to adjust an agent from a terminal and has no SDK installed on the machine. Claude Managed Agents can be reached with plain curl, since Update Agent is an HTTP call to `POST /v1/agents/{agent_id}`:

```bash
curl https://api.anthropic.com/v1/agents/$AGENT_ID \
    -H 'Content-Type: application/json' \
    -H 'anthropic-version: 2026-10-21' \
    -H 'anthropic-beta: managed-agents-2026-04-01' \
    -H "Authorization: Bearer $ANTHROPIC_API_KEY" \
    -d '{
          "description": "updated",
          "system": "You are a general-purpose agent.",
          "version": 1
        }'
```

She sets `AGENT_ID` to the agent's identifier and `ANTHROPIC_API_KEY` to her key. The `anthropic-beta` header carries the Managed Agents beta value `managed-agents-2026-04-01`. The body changes the description and the system prompt. The `version` value makes the request fail if the agent's current version on the server is not 1. The endpoint also accepts an optional `anthropic-workspace-id` header.